Before launch, the product manager of a podcast production tool asks for a list of anything that is still in beta or that has to be switched on. The tool streams episode titles through the Messages API and builds show notes with Managed Agents. One row concerns what happens when a safety check halts a response partway.

That row is streaming refusals, and it needs two entries because the status depends on the API:

| API | Status | Activation |
| --- | --- | --- |
| Messages API | Available | Always on |
| Managed Agents | Beta | Always on |

Nothing has to be enabled in either case, so the work is all in detection. The title feature checks for `stop_reason` `"refusal"` at the end of the stream. The show-notes feature checks `stop_reason.type` and `stop_details.type` on the `session.status_idle` event. The Managed Agents entry is listed only for the Claude API and Claude Platform on AWS.